A developer running Claude Code through an API key, a gateway, Google Cloud Vertex AI, or Amazon Bedrock won't have that usage counted under a project's cost code. The same goes for work in voice mode, Artifacts, Claude Meetings, Claude Design, Claude in Chrome, Claude for Office, and Claude in Slack and Microsoft Teams, and for the Claude Console and the Claude API. All of these sit outside project tags, the Claude Enterprise feature for reporting spend by code. For Claude Code on the web, project tags apply only in projects on the new version of projects, which is in beta.